**The user checks both the prompt and the answer**

When a Model Context Protocol (MCP) server asks a client for an LLM generation, the flow gives the user a chance to approve or change the request before the model sees it. The user gets another chance once the model has answered, this time to approve or edit the response before the server receives it. These two steps, both presented by the client, are the human-in-the-loop review points of the sampling flow. MCP deprecated sampling in version 2026-07-28, so new projects SHOULD NOT take it on and existing ones SHOULD move to LLM provider APIs.